**Where sandboxed commands in a chat can write and connect**

Commands that run in a Chat conversation's sandbox in Claude Desktop on third-party (3P) can contact the hosts named in `allowedEgressHosts`. Their file writes are confined to `outputs/`, the conversation's scratch folder, so nothing they write lands outside the session directory. The environment with these two properties is the advanced file analysis sandbox.